# How to edit a telemetry destination's workspace list in the Claude API

A telemetry destination, in the Claude API's Organization endpoints, is an OpenTelemetry destination registered for an organization. A destination has a workspace list, and three endpoints work on that list directly: one reads it, one adds to it and one removes from it.

**Step 1: Read the list.** Call List Telemetry Destination Workspaces, putting the destination's ID in place of `{destination_id}`.

```
GET /v1/organizations/telemetry_destinations/{destination_id}/workspaces
```

The workspaces on the destination's list come back with the newest entry first.

**Step 2: Put a workspace on the list.** The endpoint for this is Add a Telemetry Destination Workspace. Its path extends the list path with the ID of the workspace, and its method is `POST`.

```
POST /v1/organizations/telemetry_destinations/{destination_id}/workspaces/{workspace_id}
```

Each call adds one workspace, so adding two workspaces through this endpoint takes two requests, each with its own `{workspace_id}`.

**Step 3: Take a workspace off the list.** Remove a Telemetry Destination Workspace has the same path as the add call, sent with `DELETE`.

```
DELETE /v1/organizations/telemetry_destinations/{destination_id}/workspaces/{workspace_id}
```

One workspace, the one named by `{workspace_id}`, leaves the destination's workspace list.

Because the add and remove calls share a path, the HTTP method alone decides which change is made: `POST` adds and `DELETE` removes. Neither should be confused with Delete a Telemetry Destination, `DELETE /v1/organizations/telemetry_destinations/{destination_id}`, which deletes the destination together with its workspace list.